**Q: What does the first step of Anthropic's Enterprise AI Transformation Guide for Life Sciences cover?**

Step 1 is titled "Lay the foundation," and it treats AI adoption across a life sciences organization as something that starts with deliberate groundwork. It covers three jobs. The first is defining an AI strategy around life sciences use cases. The second is building alignment among scientific, regulatory and technical stakeholders. The third is establishing governance that meets Good Practice (GxP), FDA and EU AI Act requirements. A team working through Step 1 therefore settles what AI is for, who has to support it, and which regulatory requirements its governance has to satisfy.